The Enterprise Frontier Safeguards (EFS) terms do more than give an organization access to this beta offering on Claude Platform. Once they are accepted, an Organization Admin in the Claude Console is also able to turn off Anthropic Human Review. In a workspace that has EFS turned on, that review is always off, and the organization itself is responsible for reviewing any Safety Cases that Anthropic sends.